Couriers text updates to a pharmacy delivery service, and its dispatch agent on the Claude API forwards each text to Claude verbatim as a new `user` message. Meanwhile an address verification runs as an async tool call, one whose result can appear much later than the call.

That forwarding method is risky, because while a call is running Claude sometimes treats outside text in a `user` message as the call's result. A courier's "address confirmed" could be taken for the verification. When an application relays outside text, two rules apply: have the code say where the text came from, and don't send it as a `user` message on its own. The dispatch code could state, for example, that the text is a message from a courier's phone. Any risky step should still be held back by the application's own code, not by Claude's reading of the relayed text.